**Q: How do I record a Zoom co-browsing session on the customer's Salesforce case?**

The customer support co-browsing guide in the partner-built Zoom plugin (GitHub repository anthropics/knowledge-work-plugins) shows a small `logToSalesforce(caseId, sessionData)` function for this. Co-browsing here means the Zoom Cobrowse SDK, which lets a support agent view and assist a customer's browser in real time. The function updates the case through `salesforce.cases.update` and fills four custom fields: the session date, the PIN the customer shared, the agent's ID and the session length.

```javascript
// Log cobrowse session to Salesforce case
async function logToSalesforce(caseId, sessionData) {
  await salesforce.cases.update(caseId, {
    Cobrowse_Session_Date__c: new Date(),
    Cobrowse_PIN__c: sessionData.pin,
    Agent_Id__c: sessionData.agentId,
    Session_Duration__c: sessionData.duration
  });
}
```

The date comes from `new Date()` when the function runs, and the other three values come from `sessionData`.